A site reliability engineer maintains his company's internal alerts plugin. The admin has switched the feature on and approved the plugin by name and marketplace, and he has checked both spellings. Alerts still don't land in his Claude Code session.

His plugin is a Claude Code channel, an MCP server that pushes events into a running session, and channels are in research preview. Team, Enterprise, and Console admins approve plugins through the managed setting `allowedChannelPlugins`, which requires `channelsEnabled: true`. Being on that list doesn't guarantee registration. A listed channel also fails to register if its server negotiates MCP protocol revision 2026-07-28. With the allowlist entry confirmed and the plugin passed to `--channels`, the protocol revision that his server negotiates with Claude Code is the next thing for him to check.